# Decision guide: optional parts of a Zoom Meeting SDK Linux setup

The Meeting SDK Linux reference in the partner-built Zoom plugin (anthropics/knowledge-work-plugins) marks several packages and source files as optional or conditional. Four questions sort them out.

**Is the machine running Ubuntu 22/23?** If so, consider the group that the reference calls "Optional but recommended": libdbus-1-3, libglib2.0-0, libgbm1, libxfixes3, libgl1, libdrm2 and libgssapi-krb5-2.

**Will the app process video?** FFmpeg is listed as optional and intended for video processing. The reference names the same four packages for Ubuntu and for CentOS 8/9. The Ubuntu command is:

```bash
apt-get install -y libavformat-dev libavfilter-dev libavdevice-dev ffmpeg
```

**Have SDL2 errors appeared?** The reference ties its SDL2 packages to that condition, and the remedy depends on the distribution.

```bash
# Ubuntu 22/23
apt-get install -y libegl-mesa0 libsdl2-dev g++-multilib
# CentOS 8/9
sudo yum install -y SDL2-devel
```

**Does the app need raw data handlers?** The reference's CMakeLists.txt template builds its demo executable from `meeting_sdk_demo.cpp` plus `AuthServiceEventListener.cpp`, `MeetingServiceEventListener.cpp`, `MeetingReminderEventListener.cpp`, `MeetingParticipantsCtrlEventListener.cpp` and `MeetingRecordingCtrlEventListener.cpp`. The remaining four files sit under the comment "Raw data handlers (if needed)". An app that needs them keeps `ZoomSDKRenderer.cpp`, `ZoomSDKAudioRawData.cpp`, `ZoomSDKVideoSource.cpp` and `ZoomSDKVirtualAudioMicEvent.cpp` in the `add_executable` list, and an app that does not can leave them out.